# How to let Claude find one-time sign-in codes in Claude Desktop on 3P

During a task in Claude Desktop on third-party (3P), Claude can show a secure sign-in form (version 20.3155.0 or later). A password or code typed there is entered on the site by Claude Desktop, kept only in memory, and not sent to Anthropic, although Claude may be able to read it if the site shows it. Starting with version 20.10192.0, you can also have Claude search the user's connected apps, such as email, for a one-time code and offer it on that form.

**With managed configuration**

1. Update your devices first. An earlier version doesn't recognize the key.
2. Set `builtinBrowserSignInCodesEnabled` to `true` beside `builtinBrowserEnabled`:

```json
{
  "builtinBrowserEnabled": true,
  "builtinBrowserSignInCodesEnabled": true
}
```

**With the Enterprise Admin Console**

1. Leave the key unset.
2. Turn on the built-in browser in the console.
3. Turn on the **One-time sign-in codes** switch in the same section.

**What users then see**

The form names the place where Claude found the code. **Fill in** uses that code, and **Type it instead** lets the user enter one by hand.

**Before you turn it on**

A found code travels differently from a typed one. Whichever setup you use, it is part of the conversation, so it goes to your inference provider and remains in the conversation's history on the device.

Claude offers no code in three situations: on the sites of banks and payment services that Claude Desktop recognizes, on the sign-in pages of Google, Apple, Microsoft, Okta, Auth0, and GitHub, and in scheduled runs.